# Scenario walkthrough: matching a security problem to the right Claude control

An administrator faces three separate requests in one week. Each calls for a different beta capability, and none replaces the others.

**Monday: an API key was pasted into a public repository.** The control that limits where such a key can be used is the organization IP allowlist, configured in the Claude Console and currently in beta. With it in place, covered services refuse requests from addresses missing from the list. The administrator adds the company's server networks as CIDR ranges, both IPv4 and IPv6, staying under the cap of 1,000 per organization. The protection applies only to covered services.

**Wednesday: an employee in a Claude Enterprise (claude.ai) organization lost a laptop.** The administrator uses the Admin API, with the required beta header, to sign that member out of Claude everywhere. This suits the case because membership is untouched and the employee can sign back in on a replacement machine. It would be the wrong tool for someone leaving the company, since it does not remove the member.

**Friday: a manager asks for the current Security posture results and for recent attestation changes.** The Compliance API supplies both, in beta for Claude Enterprise organizations. Current results come from one endpoint:

```
GET /v1/compliance/organizations/{organization_id}/security_posture
```

Changes to attestations on the **Security posture** page of claude.ai **Organization settings** appear in the Activity Feed, so the administrator reads the feed for the second half of the question.